# Decision guide: what to put in a Claude Code subagent's `tools` field

Claude Code refuses to launch a subagent when every entry in its `tools` list fails to match a usable tool, because such a subagent couldn't act. The error reads "Agent '<name>' would be spawned with zero tools — refusing". The right fix depends on what the subagent needs.

**It should have everything subagents can use.** Delete the `tools` field. Omitting it grants every tool available to subagents and never triggers the refusal. Emptying the list is a different thing: with an empty list, or when `disallowedTools` removes every entry, Claude Code skips the refusal and launches the subagent with no tools.

**It should have a chosen set.** Keep the list. Correct each entry the error names against the tools available to subagents, and remove entries for tools this session doesn't have, for instance those of an unconnected MCP server.

**It lists `CronCreate` but can do without it.** Remove the entry. Subagents run in the background by default, and the smaller built-in tool set of background subagents drops this tool, so the error reports it as not available to subagents.

**It needs `CronCreate`.** Let Claude wait for the subagent, which runs it in the foreground, where it keeps the tool. Take `background: true` out of the definition first if it is set, since that field holds the subagent in the background.

**It lists only `Agent`.** At the subagent depth limit Claude Code withholds `Agent`, leaving such a list with nothing. Raise the depth limit or add at least one other tool.